**Keeping Zoom Video SDK state in one class on Win32**

To keep the SDK object, the session and the callback delegate together in a Win32 app, the partner-built Zoom plugin's Windows guide for the Zoom Video SDK puts them in a single native C++ class as `IZoomVideoSDK*`, `IZoomVideoSDKSession*` and `CustomZoomDelegate*` members. The UI then calls five methods, each returning `bool`:

```cpp
bool Initialize();
bool JoinSession(const std::string& name, const std::string& token, ...);
bool StartVideo();
bool StartVideoPreview(HWND hwnd);
bool SubscribeRemoteVideo(HWND hwnd, const std::string& userId);
```

Two of them take an HWND, the handle of the window where video appears. This class is named `ZoomSDKManager` and is declared in `ZoomSDKManager.h`.